**Q: Which conceptual docs does the Zoom Windows SDK skill index, and which one helps if I don't know how to build a given feature?**

Under Concepts, its "why and how" category, the index of the `zoom-meeting-sdk-windows` skill lists two documents. The SDK Architecture Pattern (`concepts/sdk-architecture-pattern.md`) is the universal implementation pattern for the Zoom Meeting SDK for Windows, and it is where the skill routes the question "How do I implement [feature]?" The Singleton Hierarchy (`concepts/singleton-hierarchy.md`) is a navigation guide for the SDK services, 4 levels deep, and it answers how to reach a specific controller or feature. The skill is part of the partner-built Zoom plugin in Anthropic's knowledge-work-plugins repository.